Suppose an agency puts a reverse proxy, redirect, or DNS record under its own domain in front of Claude for Government and gives Claude Desktop that alias to connect to. Users can't sign in through it. Claude for Government responds to sign-in solely on the host the agency was provided, while the app rejects any sign-in address that isn't on the host it was configured with. The provided host, unchanged, is therefore what belongs in the bootstrap address, which is the value of the `bootstrapUrl` setting.